**`usage.list_cost` as a check for a budget pause**

`usage.list_cost` on a Claude Managed Agents (beta) session, compared with the session's budget, helps show whether the budget paused a dynamic workflow run. It is a fallback for when the session reports `requires_action`; the other fallback is a `session.thread_status_idle` with `stop_reason` `budget_reached` from one of the session's threads. Otherwise, check the session's own `stop_reason` for `budget_reached`. These checks are needed because `workflow_run.status_idle` doesn't say whether the budget or the client's interrupt caused the pause.